`providers/schwab/read-accounts.md` is a file in Anthropic's Claude for Financial Advisors plugin, kept in the GitHub repository anthropics/claude-for-financial-advisors. It holds the rules for a read of Schwab, a custodian. Such a read pulls a household's accounts, balances, positions, tax lots, gains, transactions, money movement or alerts. The file deals only with what is particular to Schwab's answers. Everything else about the read, including the fields it fills and the status it returns, follows the read's own instructions.